Tax returns, statements from investment accounts, estimates of Social Security benefits and a breakdown of monthly expenses are the documents to gather before testing a financial plan against different scenarios. Together they form the required context for running that kind of stress test with Claude Opus 5.5, and the person uploads them alongside a description of their situation and what they want to learn.